An analyst preparing size and complexity figures for several old applications wants to know whether missing utilities on his machine will make the numbers worse. Check 2 of the `modernize-preflight` command in Anthropic's code-modernization plugin answers this before the assessment runs. It tells Claude to check each analysis tool's availability with `command -v`, note its version, and say what degrades without it.

- `scc` (or `cloc`) is used by the plugin's assess step. Without it, lines of code (LOC) and complexity fall back to `find` + `wc`, and the COCOMO index gets coarser.
- `lizard` is used by `assess --portfolio`. Without it, complexity is estimated from decision-keyword counts.

For anything missing, Claude gives the platform's install one-liner. Since the analyst plans a portfolio run, both tools matter to his figures.